A high school teacher inherits a half-finished role-playing game from last year's game club. The project was built in RPG Maker MZ, nobody left notes, and she wants to understand how it fits together and what is broken before her new students touch it. She knows the editor's menus well, so she needs explanations in the terms she sees on screen.

RPG Maker Helper by oasis-b, a plugin listed in the Claude marketplace, covers this need. With it, Claude explains an RPG Maker MV or MZ project and finds its bugs. The coverage spans events, switches, items, maps and plugins, and the explanations come in the words of the editor. The plugin is read only, so the club's project stays as it is and any changes are hers to make. To get it, she opens the RPG Maker Helper listing and chooses "Add to Claude".